The `intent.md` play in Anthropic's AI-native SDLC (software development lifecycle) playbook, where an idea is captured as a markdown proto-spec, lists no prerequisites. It does call for three pieces of infrastructure. People who are not engineers need Claude access through claude.ai or Cowork. The organization needs an agreed template for `intent.md`. Intent also needs a shared home under version control, one that the product owner watches.